Why would a sudden spike of requests fail with 429 errors when per-minute token usage on the Claude API is still under the ITPM (input tokens per minute) and OTPM (output tokens per minute) limits? The API also controls how quickly an organization's token usage on a model climbs. Even a burst lasting only a few seconds can be treated as a sharp increase. This control is the ramp limit, and it can apply to any model.